**Q: I've been contributing to the Model Context Protocol for a while. If I keep climbing the ladder, how long until someone can become a Lead Maintainer?**

No amount of contribution leads there by promotion. SEP-2148, the MCP Contributor Ladder (a Process SEP, or Specification Enhancement Proposal, created 2026-01-15 with Final status), describes Lead Maintainer as a lifetime appointment reserved for project founders. The role has no defined advancement path, and it is only assumed through succession when that becomes necessary.

Lead Maintainers hold ultimate authority over MCP's direction and governance. SEP-2148 is preserved as a historical record of the design as accepted, so changes made after finalization are not reflected in it.